**Q: Does the Claude Enterprise MCP tunnel proxy act like a typical reverse proxy and tell my server the public hostname or client IP? What about cookies?**

It doesn't. The proxy strips `Cookie`, `Forwarded`, `X-Forwarded-*`, `X-Real-IP` and similar request headers before a request reaches your MCP server, and it adds no forwarding headers of its own. The `Host` header won't reveal the public name either, because it holds the host and port of the route's internal URL.

If your server builds its public URL from `Host` or from forwarding headers, set the tunnel hostname directly in the server's configuration.